`inference.credentials.exchange.auth.type` sets how a self-hosted Claude Managed Agents server authenticates to the OAuth token endpoint that issues its model gateway tokens under `inference.credentials.supplier: oauth_exchange`. For a client secret, the value is `client_secret_basic` or `client_secret_post`. Either one requires `exchange.auth.secret_file`, the path of a file holding the secret. Setting `exchange.auth` also makes `exchange.client_id` required.

```yaml
inference:
  credentials:
    exchange:
      client_id: "<client-id>"
      auth:
        type: client_secret_basic
        secret_file: /path/to/client-secret
```